The README of Claude for Legal (GitHub repository anthropics/claude-for-legal) describes itself as the full reference for the project and sends newcomers elsewhere first: to `QUICKSTART.md`, which it says gets the install done in 60 seconds. For getting started in Cowork, the README lists installing Claude Desktop and getting access to Claude Cowork, then following the instructions in a linked video.